**A spending total a hundred times too large**

Dana founded a small startup and wrote a quick script to total last week's Claude API spending. It printed a figure roughly a hundred times what she expected, because she had added up the raw numbers and put a dollar sign in front. Her data came from the `cost_report` endpoint of Anthropic's Usage & Cost Admin API, which is called with an Admin API key. The `amount` field in its results is not in whole dollars: it must be divided by 100 to get US dollars. An `amount` of 1250 therefore means $12.50. The Claude Cookbook's cost CSV export makes the same conversion when it fills its `amount_usd` column.

```python
amount = float(result.get("amount", 0))
amount_usd = amount / 100
```

Here `result` is one entry of a time bucket's `results` list. The Python `float` call is there because `amount` should be handled as either a string or a number.